**A client just paid an invoice. Can I tell Claude to record the payment in MyCase, and clean out a duplicate record while it's at it?**

Neither is possible through Claude. The 8am MyCase plugin, which connects 8am's MyCase legal practice management software to Claude, has two stated limits that cover this request: records can't be deleted, and payments can't be recorded or moved. Both jobs have to be done in MyCase itself. Claude can still help around the edges of the task, since the plugin lets it review invoices, time entries and trust balances when you ask. On the Advanced MyCase plan it can also add and update records such as notes, time entries and expenses.